Priya, an organization Owner at a furniture retailer, spent the morning wiring Claude up to the company's orders API. The setup finished without errors, yet Claude in the #fulfillment Slack channel still can't reach the API.

She had set up a Claude Tag authorization server connection, which lets Claude trade a short-lived identity token for an access token from the retailer's own OAuth 2.0 server. Every such connection sits in an access bundle, and Claude uses it only in channels where that bundle applies, within the limits for channels with guests and Slack Connect channels. Priya created a new bundle inside the **Connect an authorization server** dialog, and a bundle made there applies nowhere until someone chooses places for it. Her fix is to choose where the bundle applies, including #fulfillment, from the Connectors tab, where federated connections are managed.